**Name and version attributes on `claude_code.plugin_installed`**

On Claude Code's `claude_code.plugin_installed` OpenTelemetry event, which is logged when a plugin finishes installing, three attributes identify what was installed: `plugin.name` (the plugin), `plugin.version` (present when the marketplace entry declares a version) and `marketplace.name` (where the plugin came from). For third-party marketplaces, Claude Code includes all three only when the environment variable `OTEL_LOG_TOOL_DETAILS` is set to `1`:

```bash
export OTEL_LOG_TOOL_DETAILS=1
```

Without that setting, a third-party install event has none of these three attributes.